**Why a reworded or longer answer could still pass**

Rephrased, reordered and expanded answers were accepted as correct in the recorded end-to-end evaluation of the Claude Cookbook's RAG (retrieval augmented generation) guide from July 2, 2024. One generated answer about Voyage embeddings presented its points in a slightly different order and explained more than the reference did, yet it passed because nothing critical was missing and nothing conflicted. Such leniency applied only when every critical point of the reference answer survived uncontradicted. The grader applying this substance-first standard was the LLM judge, Claude 3.5 Sonnet, reviewing output from Claude 3 Haiku, both older models.